**Blocked tools in Claude Tag**

**Blocked** is a permission for a tool belonging to a personal connector, which is a connector a member adds to their own claude.ai account. Two parties can set it: the member, or an Owner acting for the whole organization. In either case, Claude Tag doesn't use the tool in a Slack channel thread, even after the member has allowed the task with **Allow** or **Allow with review**.